Credentials can fail, and so can the model or an MCP server, partway through a dynamic workflow run in Claude Managed Agents (beta). None of these dependency failures terminates the run by itself. A run ends over one, with `program_error` as its `result.error.type`, only when it causes one of the run's threads to fail and the workflow permits that to end the run. To see the dependency failure itself, look at the stream of the thread where it happened, where it arrives as a `session.error` event.